**Apollo GraphOS Tools: an overview**

The Claude marketplace lists a plugin under the name "GraphOS MCP Tools", with the short description "Search Apollo docs, specs, and best practices". The listing calls the product Apollo GraphOS Tools and describes it as a hosted MCP server, which is a server that offers tools to MCP-compatible clients. Its purpose is to give AI coding agents direct access to two bodies of material: Apollo's official documentation and the Apollo Connectors specification.

An agent reaches that material through three tools. Each one has a descriptive name and an identifier. Docs Search is `ApolloDocsSearch`, Docs Read is `ApolloDocsRead`, and Connectors Spec is `ApolloConnectorsSpec`. The first two work with the documentation, and the third works with the specification.

Docs Search is the tool for finding things. It lets an agent run a query across Apollo's documentation and locate relevant guides, examples and best practices. The listing names four subject areas for these searches: GraphQL, GraphOS, schema design and deployment. An agent that is asked how to design a schema, for example, can use `ApolloDocsSearch` to look for Apollo's guides and examples on schema design.

On the question of getting started, the marketplace listing states that neither authentication nor setup is required. In its words, a user can "just point any MCP-compatible client at the endpoint and start building." The listing also carries an "Add to Claude" link.